`data` is the field that holds the results of List local sessions, the Claude Compliance API endpoint at `GET /v1/compliance/apps/sessions/local`. A successful call answers with HTTP status 200 and a JSON object, and `data` inside that object is an array with one object per local session. This shortened response keeps two fields of a single session:

```json
{
  "data": [
    {
      "type": "compliance_local_session",
      "id": "clls_eyJ2IjoxLCJvIjoiOWEx…"
    }
  ]
}
```

The array is one page of sessions, ordered by `created_at` descending.